**Q: This looks like a bug. Claude Tag quoted an article in our Slack thread, I asked it to open that same link, and it said it couldn't. How did it read the thing in the first place?**

It's expected, because searching and opening are two different operations in Claude Tag. A web search hands back content from the pages it matched, and Claude reads and cites that content. That's where the quote came from. Opening the link means fetching a URL from the channel's sandbox, which is a network request, and that succeeds only if the host is allowed.

To have Claude open such pages, allow the hosts that serve them. In an Anthropic-hosted environment, that means giving the channel an environment whose network access setting allows those hosts.